`platform_file_content_downloaded` is the Claude Compliance API activity that is logged when file content is downloaded through `GET /v1/files/{file_id}/content`. It is returned by `GET /v1/compliance/activities` as a `PlatformFileContentDownloaded` object. The object's `file_id` field is a string holding the tagged ID of the downloaded file. Alongside it are an `actor` field and the optional fields `id`, `created_at`, `organization_id` and `organization_uuid`.